# Design note: answering permission requests over our own channel

**Context.** Our agent uses the TypeScript Agent SDK, and approvals are made in a separate web interface. We want the decision to travel back as a signed HTTP POST instead of through the SDK's transport.

**Mechanism.** Ordinarily the `canUseTool` callback returns a `PermissionResult`, and the SDK sends it to Claude Code as the `control_response`. An application may send that response itself and then return `null`, which makes the SDK skip its own write. This path requires Claude Code v2.1.199 or later.

**Decisions.**

- *Correlation.* Every response we post echoes `options.requestId`, which is the `request_id` from the `control_request` envelope. The Claude Code process uses it to match our reply to the pending request.
- *Ordering.* The callback returns `null` only after the response has been sent. Any other `null` leaves the tool call blocked indefinitely, since no response follows and permission prompts have no timeout. If we cannot send, we return a deny result through the SDK.
- *Payload to the interface.* We forward `decisionReason` (why the request arose), `blockedPath` (the file path behind it, if any) and `agentID` (set inside a sub-agent). All three are optional, so the interface must render without them.
- *Accidental approval.* We forward `defaultToNo` (Agent SDK v0.3.268 or later). When it is `true`, the dialog opens on decline, approve is not pre-selected, and there is no one-key shortcut for approving.

```typescript
const canUseTool: CanUseTool = async (toolName, input, options) => {
  // sendControlResponse is ours: true once the response was sent
  const sent = await sendControlResponse(options.requestId, toolName, input);
  return sent ? null : { behavior: "deny", message: "Approval unavailable" };
};
```